**Walk me through an extraction, start to finish**

*I'm onboarding a teammate who has never called Claude from Python. What steps should I teach for pulling data out of text?*

Teach three steps, using structured outputs (Claude responses that follow a schema you send) in the Anthropic Python SDK. First, define a Pydantic model for the fields. Second, call `client.messages.parse()` with `model`, `max_tokens`, `output_format` and `messages`. Third, read the result from `response.parsed_output`.

```python
import anthropic
from pydantic import BaseModel


class Invoice(BaseModel):
    invoice_number: str
    total_amount: float


client = anthropic.Anthropic()
invoice_text = "Invoice #12345\nTotal: $500.00"

response = client.messages.parse(
    model="claude-opus-5-6",
    max_tokens=4096,
    output_format=Invoice,
    messages=[
        {"role": "user", "content": f"Extract invoice data from: {invoice_text}"}
    ],
)

print(response.parsed_output)
```

For another kind of document, change the Pydantic model and the user message.